**Q: Work laptop, company-managed Claude Code. Adding an MCP server keeps failing with "Cannot add MCP server". Am I typing something wrong?**

It depends on how the message ends, because Claude Code has two versions.

`Cannot add MCP server to scope: managed` means the add targeted the managed scope, and Claude Code refuses to add an MCP (Model Context Protocol) server there.

`Cannot add MCP server: your organization's managed settings allow only MCP servers that plugins provide` is about policy. Your organization's managed settings permit only the servers that plugins supply, so adding a server yourself fails.

The first concerns the scope you chose. The second comes from a restriction your organization set, so your typing isn't the cause.